"Zero Trust for AI Agents" is a guide published on claude.com. It presents a security framework for deploying autonomous AI agents in the enterprise, and its subtitle states that scope directly: "A security framework for deploying autonomous AI agents in the enterprise." The guide sits among the resource guides on claude.com, at https://claude.com/resources/guides/zero-trust-for-ai-agents, and it is listed as a 69-minute read.